Sofia's test for a school field-trip planner asserts that Claude must use the grouping tool she added. The test fails because Claude called the weather and time tools directly, side by side in one turn.

Nothing is broken. In the batch tool pattern from the Claude Cookbook (March 5, 2025), offering `batch_tool`, a meta-tool that wraps other tool calls, leaves Claude two options: one `batch_tool` invocation, or direct parallel calls, which `claude-sonnet-5-5` made in the recorded run. Both deliver every call in one turn, so her Python handler should accept either shape. Here `process_tool_call` is her function that runs a named tool:

```python
import json

def process_tool_with_maybe_batch(tool_name, tool_input):
    if tool_name == "batch_tool":
        results = []
        for invocation in tool_input["invocations"]:
            results.append(
                process_tool_call(invocation["name"], json.loads(invocation["arguments"]))
            )
        return "\n".join(results)
    else:
        return process_tool_call(tool_name, tool_input)
```

A batched call is unpacked, and any other tool name is dispatched normally.